While reviewing a colleague's training script, an AWS administrator wants to confirm which Claude model the job starts from. In an Amazon Bedrock finetuning job launched with Python's `boto3`, that choice sits in the `baseModelIdentifier` argument of `create_model_customization_job`, and the Claude Cookbook tutorial published on August 19, 2024 fills it with a foundation-model ARN.

One mismatch deserves her attention if the script was copied from there. The tutorial is titled "Finetuning Claude 3 Haiku on Bedrock", yet the ARN in its code names `anthropic.claude-haiku-4-5-20251001-v1:0:200k` in `us-east-1`:

```python
base_model_id = (
    "arn:aws:bedrock:us-east-1::foundation-model/anthropic.claude-haiku-4-5-20251001-v1:0:200k"
)
```

The job receives this value as `baseModelIdentifier=base_model_id`. The administrator should read the ARN in the script, rather than the tutorial's title, to see which base model the code names.